**Q: How can I confirm that the Helm cleanup of a compromised Claude Enterprise MCP tunnel left nothing behind?**

Once the Secrets are deleted, list what remains:

```bash
kubectl -n mcp-tunnel get pods,secrets
```

Nothing from the install should appear, apart from renewal pods that stay on Argo CD. If a failed setup Job or its pods remain, remove the Job and its objects:

```bash
kubectl delete job,sa,role,rolebinding,netpol -n mcp-tunnel \
  --field-selector metadata.name=mcp-tunnel-setup
```

With Argo CD, an object can stay even after that. Remove its `argocd.argoproj.io/hook-finalizer` finalizer, for example with `kubectl edit`. For an install with another name, use that name in place of `mcp-tunnel` in each command.